**Models that always put between-call reasoning in thinking blocks**

Thinking blocks are the Claude API content blocks that hold reasoning. On the following models, reasoning between tool calls always appears in them:

- Claude Fable 5.2, Claude Fable 5.1, and Claude Fable 5
- Claude Mythos 5.2, Claude Mythos 5.1, Claude Mythos 5, and Claude Mythos Preview
- Claude Opus 5.6, Claude Opus 5.5, Claude Opus 5, Claude Opus 4.8, and Claude Opus 4.7
- Claude Sonnet 5.6 and Claude Sonnet 5.5